Suppose someone holds a huge financial document and asks Claude, "What risk factors does this company have?" Claude can only answer well if the right information from that document reaches its prompt. Working out which information that is, and delivering it, is the fundamental challenge of asking specific questions about very large documents. Retrieval Augmented Generation (RAG) is the technique that solves it.